**Making a repository read-only for a session takes more than one Bundle edit**

An admin moves `acme/api` to the read-only list of a shared Bundle, yet sessions in one Slack channel can still write to it. A possible cause is a second Bundle, for instance the channel's own Bundle, which Claude Tag manages. As long as any Bundle that a session has grants write access, the session can write. In the beta Claude Tag API, offered only to Claude Enterprise organizations, access from other Bundles is one kind of access that a removal leaves.